# Worked Example: Connecting the Claude Office Add-in to Vertex AI

An admin whose infrastructure is on Google Cloud runs `/claude-for-msft-365-install:setup`, the setup wizard of Anthropic's `claude-for-msft-365-install` plugin, and takes the `vertex` path. On this path the Claude Office add-in calls Google Vertex AI directly, and the thing to provision is a Google OAuth client.

The admin first confirms the GCP project ID and a region that has Claude model quota. That region is typically `us-east5`.

No `gcloud` command creates the OAuth client, so this part happens in the Google Cloud console. The admin opens the credentials page with the project ID filled in:

```
https://console.cloud.google.com/apis/credentials?project=<PROJECT_ID>
```

After choosing **Create Credentials** and then **OAuth client ID**, the admin enters:

- Application type: **Web application**
- Name: `Claude for Office`
- Authorized redirect URI: `https://pivot.claude.ai/auth/callback`

Clicking **Create** produces a Client ID and a Client Secret. The wizard has Claude ask for them in plain words, along the lines of "paste the Client ID when you have it," and read each from the admin's next message. It tells Claude not to use the AskUserQuestion tool here: that tool picks among choices, while the admin has a string to hand over. The wizard saves it for branch points like gateway versus Vertex.

The Vertex API also has to be enabled:

```bash
gcloud services enable aiplatform.googleapis.com --project=<PROJECT_ID>
```

Four values now feed the manifest: `gcp_project_id`, `gcp_region`, `google_client_id` and `google_client_secret`. Because this path authenticates with Google OAuth instead of Entra, the admin can skip Entra admin consent, unless the organization also chooses per-user config.